The settings screen of a white-label writing assistant has a model dropdown. For clients whose safety data will go to a bucket held by the vendor or the client, the developer needs an allowlist of model IDs to fill it.

That arrangement is Enterprise Frontier Safeguards (EFS) offered to customers, in beta, and it supports these models:

```
claude-fable-5-2
claude-fable-5-1
claude-fable-5
claude-opus-5-6
claude-opus-5-5
claude-opus-5
claude-opus-4-8
claude-opus-4-7
claude-opus-4-6
claude-opus-4-5-20251101
claude-sonnet-5-6
claude-sonnet-5-5
claude-sonnet-5
claude-sonnet-4-6
claude-haiku-5-5
claude-haiku-4-5-20251001
```

The sixteen IDs span the Fable, Opus, Sonnet and Haiku families. Two of them, `claude-opus-4-5-20251101` and `claude-haiku-4-5-20251001`, include a date suffix that belongs in the ID. The dropdown for EFS clients should be built from this list.